**The refresh worked but the secret store write didn't**

Fresh tokens that couldn't be saved are not lost in Anthropic's Linked billing refresh sample (Claude Platform OAuth, beta): the error hands them over in `new_tokens` for you to store. The same error marks any case where the refresh token must not be resent, and `refresh_connection()` keeps failing with it for that customer. Two Python fields in the stored record show why:

```python
on_hold: bool = False  # True: the refresh token might have been used
hold_reason: str | None = None  # "lost" or "invalid_grant"
```

The error is `RefreshOnHoldError`, or `RefreshOnHoldException` in C#, Java and PHP.